**Getting real AWS or Google Cloud credentials into a Claude Code cloud session**

Real AWS or Google Cloud credentials for a Claude Code cloud session come from network secrets, which are stored in the cloud environment that the session runs in. Finding that a variable like `AWS_ACCESS_KEY_ID` already has a value doesn't show that a real key is there. The session can fill such a variable with a placeholder, which you can recognize by its value, `proxy-injected`.